How much ERP data a person can see through Claude is set by the user rights that the person holds in MRPeasy, the manufacturing ERP system. Records outside those rights are not shown. This limit, together with a sign-in that uses the person's MRPeasy account, is how access works in the read-only MRPeasy plugin from the Claude plugin marketplace.